Intraday positioning is one of the capabilities of the Omega Point connector for Claude, which gives Claude access to the analytics of the Omega Point investment intelligence platform. It lets a user explore a portfolio's exposures and its P&L drivers, the things driving profit and loss. The data that it works from is the latest intraday update.